# How to check extended thinking support on AWS, Google Cloud and Microsoft Foundry

Before sending `thinking.type: "enabled"` with `budget_tokens` to a Claude model on a cloud platform, confirm that the pairing of platform and model supports it. This setting is called extended thinking. It works through the Messages API on a limited set of models, and the set is not the same everywhere.

1. **Name the exact offering.** A cloud provider's name is not enough. Amazon Bedrock and Amazon Bedrock (bedrock-runtime) are separate entries, and so are Microsoft Foundry hosted on Azure and Microsoft Foundry hosted on Anthropic.
2. **Place it in a group.** The single-model group holds Amazon Bedrock and Foundry hosted on Azure. The four-model group holds Amazon Bedrock (bedrock-runtime), Claude Platform on AWS, Claude Models on Google Cloud (Anthropic managed), Claude Models on Google Cloud (Google managed) and Foundry hosted on Anthropic.
3. **Look up the model.** In the single-model group, only Claude Haiku 4.5 qualifies. In the four-model group, Claude Opus 4.5 and Claude Haiku 4.5 are available, while Claude Opus 4.6 and Claude Sonnet 4.6 are deprecated.
4. **Act on the status.** With an available model that rejects adaptive thinking, set a budget of at least 1,024 tokens and below `max_tokens`. With code on a deprecated pairing, plan the migration to adaptive thinking.

As an example, a team that wants a budget on Claude Opus 4.5 can use Claude Platform on AWS, bedrock-runtime or either Google Cloud offering. On Foundry, that team needs the Anthropic hosting, because the Azure hosting does not list Claude Opus 4.5 for extended thinking.